**When creating or updating a telemetry destination, which type sets the workspace coverage?**

That is `TelemetryDestinationWorkspacesParams`. In the Claude API, a create request or an update request uses it to say which of the organization's workspaces the telemetry destination (a registered OpenTelemetry destination) should cover. It has three variants:

```
TelemetryDestinationWorkspacesParams = TelemetryDestinationWorkspacesAllParams
  or TelemetryDestinationWorkspacesIncludeParams
  or TelemetryDestinationWorkspacesExcludeParams
```

Both request types accept it: creation at `POST /v1/organizations/telemetry_destinations` and updates at `POST /v1/organizations/telemetry_destinations/{destination_id}`. The names mirror those of `TelemetryDestinationWorkspaces`, which describes a destination's coverage, with a `Params` suffix marking the form a request sets.